Consider an organization whose local Code tab sessions in Claude Desktop (v1.44121.0 or later) should use the proxy at `http://proxy.example.com:8080`, while `git.example.com` is reached without it. Changing the address takes three variables, and the bypass list keeps the local entries next to the Git host. The administrator deploys them in the `env` block of Claude Code's managed settings:

```json
{
  "env": {
    "HTTPS_PROXY": "http://proxy.example.com:8080",
    "HTTP_PROXY": "http://proxy.example.com:8080",
    "NO_PROXY": "localhost,127.0.0.1,::1,.local,git.example.com"
  }
}
```